A logistics startup that summarizes shipping manifests with Claude is comparing five cloud routes, and its finance lead wants to know who sends the bill and where the price list lives for each. The routes fall into two groups. Amazon Bedrock and Claude Models on Google Cloud (Google managed) are partner-operated: the cloud provider invoices the customer, and the official prices are on the provider's own pages, https://aws.amazon.com/bedrock/pricing/ for Bedrock and https://cloud.google.com/vertex-ai/generative-ai/pricing#claude-models for Google Cloud. The other three, Claude Platform on AWS, Claude Models on Google Cloud (Anthropic managed) and Claude in Microsoft Foundry, are cloud platforms that Anthropic operates, and they are billed through a marketplace. Google Cloud appears in both groups, so the spreadsheet needs separate rows for the Google managed and Anthropic managed offerings.